The PostHog connector, as its Claude marketplace listing describes it, helps users find their way around their PostHog data. A user can browse event and property definitions to understand the data model, search across all PostHog entities, and look up PostHog docs to get context while working with Claude.